Suppose a Claude Enterprise exporter asks the Compliance API's remote session messages endpoint for `limit=1000` and receives only 240 messages. Stopping there could drop part of the transcript: a response that reaches its size limit ends the page ahead of the requested count. A short page therefore says nothing about completeness. The exporter's loop should end on one condition, a `null` value in `next_page`.